The Agent object is the persisted, versioned record in which Claude Managed Agents keeps an agent's capabilities and persona. It stores the model, the system prompt, the tools, the MCP servers and the skills. Sessions, the stateful interactions with an agent, point to this record by its ID, so it has to exist before any session can start. It is created with this call:

```
POST /v1/agents
```